While debugging why a podcast-transcript fact checker flagged a true statement, its developer dumps the raw Messages API response from Claude Sonnet 5.6. There is a block for the model's reasoning, but it holds only an opaque signature. He suspects his logging layer is stripping the content.

His logger is fine. By default, a `thinking` block from Claude Sonnet 5.6 has a signature and no text. Two things are hidden as a result: the model's reasoning, and the progress updates, which are the notes the model writes between tool calls about what it is doing.

To see text in those blocks, he sets `display` in the thinking configuration. The value `"summarized"` returns summaries of the reasoning together with the progress updates:

```python
thinking={"type": "adaptive", "display": "summarized"}
```

The value `"updates"` returns only a summary of each progress update and needs the `thinking-display-updates-2026-08-18` beta header.